**Adaptive thinking and effort across Claude models**

Thinking on Claude models comes in two modes. In extended thinking, found on earlier models, the developer sets the amount by hand with `budget_tokens`. In adaptive thinking, the model decides how much to think, and the developer steers that decision with the effort parameter. Effort governs thinking depth, latency, and cost, so each workload deserves its own level.

Adaptive models differ in whether thinking is always on and in the effort they default to on the Claude API.

| Model | Thinking | Default effort | Input / output per MTok | Knowledge cutoff |
| :-- | :-- | :-- | :-- | :-- |
| Claude Fable 5.2 | Adaptive, always on | `high` | $8 / $40 | June 2026 |
| Claude Opus 5.6 | Adaptive, always on | `medium` | $4 / $20 | October 2026 |
| Claude Sonnet 5.6 | Adaptive, always on | `medium` | $2 / $10 | October 2026 |
| Claude Haiku 5.5 | Adaptive | `medium` | From $0.10 / $0.50 | June 2026 |
| Claude Sonnet 5.5 (legacy) | Adaptive | `high` | $2 / $10 | June 2026 |

All five have a 1M-token context window and 128K max output on the synchronous Messages API.

Claude Sonnet 5.5 thinks adaptively unless told otherwise. Its lowest setting removes the up-front thinking:

```
thinking: {type: "between_tools"}
```

This setting must be sent at `high` effort or below. The type `"disabled"` is rejected by Claude Sonnet 5.5 with a 400 error.

The two Sonnet rows match on price, context, and output limit. A request that names no effort level runs at `high` on Claude Sonnet 5.5 and at `medium` on Claude Sonnet 5.6, where adaptive thinking is always on.